**Briefing: the Claude Skills Cookbook and its license**

The Claude Skills Cookbook is a guide to Claude's Skills feature, kept in the `skills/` directory of Anthropic's GitHub repository `anthropics/claude-cookbooks`. Skills are organized packages of instructions, executable code and resources that give Claude specialized capabilities for specific tasks, and Claude can discover and load them dynamically.

*Contents.* The cookbook is built around three Jupyter notebooks. Notebook 1, "Introduction to Skills," covers the Skills architecture, API setup with beta headers, and first Excel, PowerPoint and PDF outputs. Notebook 2, "Financial Applications," works through financial dashboards, portfolio analysis and cross-format workflows that run from CSV to Excel to PowerPoint to PDF. Notebook 3, "Custom Skills Development," builds a financial ratio calculator, a company brand guidelines skill and a financial modeling suite.

*License.* The Claude Skills Cookbook is provided under the MIT License. Its README names the license and refers readers to the LICENSE file for details. The README also describes the cookbook's examples as code that developers can adapt for immediate use.

*Contributions.* The cookbook welcomes contributions, with guidelines set out in CONTRIBUTING.md. The top-level README of `anthropics/claude-cookbooks` asks contributors to review existing issues and pull requests to avoid duplicating effort.

*Questions.* Readers with questions are directed to the FAQ at `docs/FAQ.md` or asked to open an issue, and the repository's issues are tracked at https://github.com/anthropics/claude-cookbooks/issues. The acknowledgments thank the Anthropic team for developing the Skills feature and providing the SDK.